AJ Yawn, Partner in Charge, Product & Innovation at Armanino LLP, said the firm evaluated every foundation model available on Amazon Bedrock and found Claude to be the consistent top performer. In his opinion Claude hallucinates a lot less, and its output quality is significantly better than that of any other model Armanino evaluated. He summed it up: "It's simply night and day." Elsewhere in Anthropic's case study, Yawn names the Claude 3 model family as the models that impressed him.